# Worked example: fast mode toggles and the prompt cache in Claude Code

Claude Code keeps one prompt cache for fast mode and another for standard speed, and neither speed can read what the other stored. This example follows one long session through four speed changes.

**Change 1: first activation, mid-turn.** After an hour of work at standard speed, Priya runs `/fast` while Claude is still working. The running turn completes at standard speed. When she sends her next prompt, the first request of that turn bills the whole conversation so far as a cache write at fast mode pricing. Enabling fast mode at the start of the session would have kept that charge small.

One variation matters here. If running `/fast` also switches the model, that model switch starts a fresh cache by itself, beginning with the next request inside the running turn and not waiting for the following one.

**Change 2: a rate limit.** Some turns later, Priya hits a rate limit and Claude Code falls back to standard speed without any command from her. This counts as a toggle. The request reads uncached whatever standard speed doesn't have cached, including the exchanges that took place in fast mode.

**Change 3: the automatic return.** Claude Code later goes back to fast mode. That is another toggle, and the content missing from the fast mode cache, such as the turns handled during the fallback, is read uncached.

**Change 4: turning it off.** Priya disables fast mode herself. The rule is the same as for the automatic changes: after the first activation, every toggle reads uncached whatever the speed being switched to lacks in its cache.